Revenue of $200M in a $100B market works out to a 0.2% share, which is too small for the company to be #1. A pitch deck that pairs that revenue figure with the claim "#1 in a $100B market" therefore fails on plausibility. The numbers are hypothetical and describe no named company. They are the example used to show Claude how to test market claims in ib-check-deck, a skill from Anthropic's anthropics/financial-services repository.